**I assumed Claude Code only runs in a terminal. Is that right, and what would engineers at a buy-side firm actually ask it to do?**

That assumption is too narrow. Anthropic's guide "The AI investment firm" lists four places from which engineers work with Claude Code in the firm's codebase: the terminal, a code editor, the browser, or Slack. As for the work itself, the guide describes engineers asking Claude Code to map a repository or to modernize legacy code. It can also take a ticket and turn it into a pull request, with changes that span many files.